A backend engineer, Ingrid, is building a wedding-stationery advisor that should only interview the couple and suggest a direction. During testing, the agent tried to write files and run commands on her server, and she has been adding "please don't touch the disk" to every prompt.

The TypeScript Claude Agent SDK lets her remove those abilities through the `tools` option of `query()`:

```ts
tools: ["AskUserQuestion"],
```

`AskUserQuestion` is the tool that Claude uses to ask the user clarifying questions with selectable options. Listing it alone restricts the toolset to just that one tool, so Claude has no choice but to ask questions rather than take actions like writing files or running commands.

The branding assistant in the AskUserQuestion HTML previews demo (anthropics/claude-agent-sdk-demos) is configured this way, together with `permissionMode: "plan"`, which nudges Claude to ask before acting.